**`continuation_excluded` is never returned**

`continuation_excluded` appears among the `reason` values of `usage.fallback_credit`, the outcome object in Claude's fallback credit beta, but responses don't carry it. The case behind it is a retry that continues the refused response although the request can't be continued. Such a retry is rejected with a 400 error in both redemption modes, `strict` and `best_effort`. Client code has nothing to handle for this reason value, because the situation surfaces as the 400.